`tool_response`, in a Python tool runner loop for the Claude API (beta), is the dict with `"role": "user"` and a `"content"` list that `runner.generate_tool_call_response()` returns. The loop starts it at `None` and fills it only when `message.stop_reason == "tool_use"`. If it holds a value, every `"tool_result"` block gets `cache_control` to enable prompt caching, and the message and response are appended together.

```python
for message in runner:
    tool_response = None
    if message.stop_reason == "tool_use":
        tool_response = runner.generate_tool_call_response()

    if tool_response is not None:
        for block in tool_response["content"]:
            if block["type"] == "tool_result":
                block["cache_control"] = {"type": "ephemeral"}
        runner.append_messages(message, tool_response)
```